**Who decides how much Claude thinks? Two control models**

Claude models have offered two ways of governing thinking. In *extended thinking*, found on earlier models, the developer sets the amount manually through `budget_tokens`. In *adaptive thinking*, the model makes that judgment and the developer influences it through the *effort* parameter. Claude Opus 5 belongs to the second group, and on the Claude API its effort defaults to `high`.

Consider a tool that sends Claude Opus 5 photographed whiteboards along with written questions, which suits a model whose inputs are text and images and whose output is text. One request asks for a transcription; the next asks whether the sketched architecture holds together. The developer does not pick a thinking budget for each. Claude Opus 5 chooses how much thinking to apply, steered by effort. Thinking is separate from knowledge: both the reliable knowledge cutoff and the training data cutoff of Claude Opus 5 are May 2026, earlier than the knowledge cutoff of any current model (Jun 2026 for Claude Fable 5.2 and Claude Haiku 5.5, Oct 2026 for Claude Opus 5.6 and Claude Sonnet 5.6).

Defaults belong to the model version. If the whiteboard tool never sets effort and later moves to Claude Opus 5.6, it runs at `medium` on the Claude API rather than `high`, and adaptive thinking is always on there. The size limits give no hint of this change, because both models have a 1M-token context window and 128K max output.

An application does not need to hard-code what a model supports. Querying the Models API returns the limits and capabilities of Claude Opus 5.